A furniture manufacturer's configuration tool cuts long values at a fixed length, and nobody notices until a job that reads Claude activity fails on its first run. The Compliance API answers with a 401 and this body:

```json
{
  "error": {
    "type": "authentication_error",
    "message": "API key is invalid."
  }
}
```

`API key is invalid.` means the value sent does not match a usable key, for example because it was truncated or altered when it was stored. The developer compares what the client actually sends with the secret saved when the key was created. If the saved secret is intact and only the client's value differs, correcting that value and resending is enough. If the saved copy is itself wrong, a new key has to be created, because the full secret is shown only once. Resending the same value will not succeed.